The Terraform variable `transcripts_expiry_days` governs transcript lifetime in a Claude Enterprise Frontier Safeguards (EFS) Amazon S3 bucket. It defaults to 28 and accepts only whole numbers from 1 to 28. Leave it at the default unless Anthropic supplies a different number. When a transcript expires, it turns into a noncurrent version, and that version expires 3 days afterwards. The variable also affects review summaries: a summary expires after this many days, or after `review_expiry_days` (the review file lifetime) if that value is smaller.